Catching a developer's wrong first login during a Console-to-Enterprise migration of Claude Code requires a policy that is on the machine before anyone signs in. Settings pushed from the admin console (server-managed settings) can't do this, since a client receives them only once the user is signed in. IT therefore delivers the organization pin through an MDM policy or an endpoint-managed file. Because the two delivery channels never combine, a company that also runs server-managed settings has to repeat the pin in them. The pin is the Claude Enterprise organization's UUID, set as the value of `forceLoginOrgUUID`.